**Removing a needless "Connect" sign-in for an Enterprise Admin Console server**

The Claude for M365 add-in can offer a sign-in for an MCP server that has no authentication, and such a server can't complete it. For a server configured in the Enterprise Admin Console on a third-party platform deployment, two settings change together. "Headers" gets one or more entries, `X-Tenant-ID` for example, which the server has to allow under CORS (cross-origin resource sharing). "OAuth" becomes "None". Users whose add-in is open may see "Connect" until it reloads.